Drafting directions for a running club's race-results tool, a developer opens with paragraphs on what a marathon is and how a CSV file separates columns. The club's own age-group scoring rule appears near the end.

An Agent Skill on Claude Platform should start from the default assumption that Claude is already very smart, and add only context that Claude does not already have. Each piece of information gets challenged with three questions:

* "Does Claude really need this explanation?"
* "Can I assume Claude has this information?"
* "Does this paragraph justify its token cost?"

The marathon and CSV paragraphs are general knowledge, so they fail and get deleted. The club's scoring rule is local information that Claude cannot be assumed to have, so it stays. The cut matters because a loaded `SKILL.md` competes with other context for the context window.